An email or attachment has to reach the connector's server before its Microsoft Purview label can be read; the server then keeps it from Claude when the label is blocked or undeterminable. SharePoint and OneDrive files work the other way around, with the label read ahead of any download, and the brief file excerpts that Microsoft's search results can include are stripped out before reaching Claude. This is how sensitivity label blocking operates in Claude's Microsoft 365 connector on Enterprise plans.